**Changing the hostname of Claude apps gateway**

Moving Claude apps gateway to a new hostname takes more than a proxy change, since the gateway pays no attention to `X-Forwarded-Proto` or `X-Forwarded-Host`. It does read client IPs from `X-Forwarded-For`, but only with `listen.trusted_proxies` configured. Before anyone signs in for the first time, the OAuth client must list `<public_url>/oauth/callback` as its authorized redirect URI. A new origin also requires a redeploy, because the gateway derives its public origin solely from `listen.public_url` in `gateway.yaml`.